SaaS vendors, hardware distributors and services firms work from completely different playbooks, so setup of Anthropic's Corporate Counsel Plugin asks "What does [your company] do?" and ranks it as the most important piece of context. Typing a full answer is optional. A link to the latest 10-K, a Wikipedia article, an "about" page or the company website is accepted, as is a single sentence naming the product, the buyers and the route: direct sales, channel, marketplace or subscription. The question appears in the corporate-legal `/cold-start-interview` skill in anthropics/claude-for-legal.